Context editing gives Claude API developers two additional strategies for managing what occupies the context window. Tool result clearing clears old tool results in agentic workflows. Thinking block clearing manages thinking blocks from earlier turns. Both serve needs that are more specialized than the one handled by server-side compaction, the beta feature (Claude 4.6 and later models, Claude Mythos Preview) that summarizes earlier conversation on the server when conversations approach the context window limit.